Linking hundreds of dissimilar technology systems once demanded custom integrations too costly and slow to be practical, and the resulting fragmentation held back innovation and collaboration at first. "Imagine trying to orchestrate a symphony where each musician speaks a different language" was how one engineer described it, adding that AI now works as a "universal translator" among those systems. The engineer was Justin Watts, Distinguished Engineer at TELUS, quoted in Anthropic's customer story about the company.